**Q: Since updating Claude Desktop, an internal site that asks for my client certificate won't load in the built-in browser. It was fine last week. What happened?**

That matches a breaking change in Claude Desktop v5.11492.0 (2026-11-12). From that release, the built-in browser and preview panes sent a client certificate only to sites listed in the managed configuration key `builtinBrowserClientCertificateHosts`. Other sites that required one stopped loading there.

An administrator had to add the site through machine-wide device management, the only place the key was read. A device with no device management could not list any site. Behind a proxy that required a certificate, the proxy had to be listed as `host:port`. If the proxy asked during each site's own connection, the entry to use was `*`.